Any payment dispute opened during the reporting window is placed by name on the watch list of the pulse report, and any failed charge above 200 in the business's currency is flagged after a read of charges/payment intents. Revenue, meanwhile, is counted from invoices paid in the window, retrieved with `list_invoices`. These are the rules that the business-pulse skill in Anthropic's Small Business plugin applies when the connected payment processor is Stripe.